**My session update gets rejected whenever `vault_ids` is in the body. Am I formatting it wrong?**

Formatting won't fix it, because the field isn't accepted there at all. In Claude Managed Agents (beta), `vault_ids`, the field that carries a session's vault IDs, is create-only. You can set it on CreateSession (`POST /v1/sessions`), and UpdateSession (`POST /v1/sessions/{session_id}`) rejects it.

Remove `vault_ids` from the update body. If your code reuses its create payload for updates, build a separate payload containing only updatable fields: `metadata`, `title`, `agent.tools`, `agent.mcp_servers` or `budget`. When the work needs a different set of vaults, create a new session and pass the right `vault_ids` at that point.